**How to monitor logins and MCP server health in Claude Code**

Claude Code reports sign-ins and MCP server connections as OpenTelemetry events, which travel through the logs exporter.

1. Enable telemetry and event export. The last variable adds server names and error text.

```bash
export CLAUDE_CODE_ENABLE_TELEMETRY=1
export OTEL_LOGS_EXPORTER=otlp
export OTEL_EXPORTER_OTLP_PROTOCOL=grpc
export OTEL_EXPORTER_OTLP_ENDPOINT=http://localhost:4317
export OTEL_LOG_TOOL_DETAILS=1
claude
```

2. Query `claude_code.auth` for sign-in activity. It is logged when `/login` or `/logout` completes. Split on `action` (`"login"` or `"logout"`), `success` (`"true"` or `"false"`), and `auth_method` (such as `"oauth"`). Failures add `error_category`, plus `status_code` as a string when the failure was an HTTP error. The raw error message never appears.

3. Query `claude_code.mcp_server_connection` for servers that connect, disconnect, or fail to connect. Filter `status` for `"failed"` (the other values are `"connected"` and `"disconnected"`) and read `error_code`. Break results down by `transport_type` (such as `"stdio"`, `"sse"`, or `"http"`) and `server_scope` (such as `"user"`, `"project"`, or `"local"`), and chart `duration_ms` for the connection attempt time. The configured `server_name` and the full `error` message are present only with `OTEL_LOG_TOOL_DETAILS=1`.

4. Attribute failures to plugins. When `is_plugin` is `true`, the event includes `plugin_id_hash`, a stable hash of the plugin name and marketplace, and `plugin.name`. Plugins from official Anthropic marketplaces and the built-in bundle are identified by name. Third-party plugins appear as the literal `"third-party"` unless `OTEL_LOG_TOOL_DETAILS=1` is set. Both attributes go to your own monitoring backend and are not sent to Anthropic.